**Claude Tag deal-state prompts**

A deal-state prompt in Claude Tag is a Slack message that a user pastes in the account or deal channel. Claude pulls from two places: the connected CRM and the discussion in the channel. It posts progress in the thread of that message, and the result is posted in the same thread. What the result contains depends on the prompt, which might ask for one account's state, a pre-call brief, or a scheduled pipeline digest.